**Our orchestration is homegrown, no framework. My understanding is the single-agent-loop skill doesn't care which framework you use. Correct? And where does it put its notes?**

Correct. The single-agent-loop skill, part of Anthropic's single agent loop kit, reads whatever orchestration code is in the repo, so it is not tied to a framework. Orchestration code here means the code that routes work among your subagents, and a homegrown version is what the skill will read if that is what your repo contains. As for notes, the skill keeps them in a `single-loop/` folder in your repo.